**Oops. I archived the wrong dream in Claude Managed Agents. Which call restores it, and did I just lose the memory store it made?**

No call restores it: archiving a dream is permanent, and there is no unarchive. The effect is small, though. For a dream (the research preview job that reorganizes a memory store from past sessions), archive sets the `archived_at` field and leaves `status` unchanged. It applies to dreams that are `completed`, `failed` or `canceled`, so a completed dream still reads `completed` afterward. Java and PHP call the field `archivedAt`, while C# and Go use `ArchivedAt`.

Your memory store is fine. Archiving the dream does not touch its output store, which you manage separately through the Memory Stores API. The dream itself also remains readable by ID.